**`or "Unknown"` versus a `get` default**

*Code review nit: the Python MCP weather tutorial writes `props.get("event") or "Unknown"`. Shouldn't that be `props.get("event", "Unknown")`?*

The `or` is deliberate. The National Weather Service API sends these alert fields as explicit nulls rather than leaving them out, and a `dict.get` default only applies when the key is missing. With a null value present, the default would be skipped, while `or` supplies the fallback in both cases. The `get_alerts` tool in the tutorial (Python MCP SDK 2.4.0 or higher) uses it for every field of its `Alert` model, where `props` is one alert's properties dictionary:

```python
Alert(
    event=props.get("event") or "Unknown",
    area=props.get("areaDesc") or "Unknown",
    severity=props.get("severity") or "Unknown",
    description=props.get("description") or "No description available",
    instructions=props.get("instruction") or "No specific instructions provided",
)
```